The Anthropic Consumer Terms of Service and Privacy Policy do not apply to use of the Claude for Education plan where Anthropic acts as the data processor. The Privacy Policy does cover a different role: it describes how Anthropic collects, uses and shares personal information when acting as a data controller in providing the Claude services to a university. Use of the plan account itself is governed by the agreement between Anthropic and the university.